`computer-use-2025-01-24` is the beta header that Claude Haiku 4.5 requires for the computer use tool, the Claude Platform feature for screenshot, mouse, and keyboard control of a desktop. The header belongs to the earlier `computer_20250124` tool version and must be present on every request that uses it. Beta headers give access to experimental features and new model capabilities before these become part of the standard API.